**Why the controller install printed a report and changed nothing**

An administrator preparing a non-GKE cluster for Claude Managed Agents sandboxes may see the controller install list its findings and leave the cluster untouched. This happens when an Agent Sandbox controller, or that controller's CustomResourceDefinitions, are already present. Only an existing controller whose image reference carries the recorded digest avoids this outcome, and a tag with no digest is not enough. The safeguard is part of `install-agent-sandbox.sh`.